To keep prompts lean, the builder of a theatre's stage-management assistant made "hide until needed" the default in the helper that assembles every tool entry. Now the Claude API answers each request to `claude-opus-5` with HTTP 400:

```json
{
  "type": "error",
  "error": {
    "type": "invalid_request_error",
    "message": "At least one tool must have defer_loading=false. All tools cannot be deferred."
  }
}
```

The default is `defer_loading: true`, which keeps a tool out of context until Claude discovers it with the tool search tool. The helper applied it to every entry, including the search tool. A request must keep at least one tool non-deferred, and the search tool must never be deferred. Declaring it without the field clears the error:

```json
{
  "type": "tool_search_tool_regex_20251119",
  "name": "tool_search_tool_regex"
}
```

The 3–5 most used tools, such as the cue-list lookup, are also best left non-deferred so they can be called without a search.